# Help desk triage note: who can fix a Claude Tag DM problem

Reports about direct messages (DMs) with Claude Tag, the `@Claude` app in Slack, land with different people. "Claude admin" here means whoever manages the organization's Claude account at claude.ai, often someone other than the Slack administrator.

**The user can handle it.** When "I couldn't find a Claude Code environment for your account" persists in a DM after mentioning Claude again, the environment selected for that account may no longer be available. The user checks it at `claude.ai/code`.

**The Claude admin handles it.** Two reports go here. One is a channel, not a DM, showing session-start failures that mention an environment. The other is the DM reply that begins "Your Claude account is connected, but it doesn't have access in this organization yet, usually because it needs a seat that includes Claude Code." That user's seat doesn't qualify for one-to-one DMs, so the admin reviews the seat assignment, and the user mentions Claude again once the seat is added. Channel mentions continue to work in the meantime.

**An Owner handles it.** "Your Claude admin has disabled sending direct messages to Claude." signals that DMs, group DMs among them, are switched off across the organization. An Owner of the Claude organization can turn them back on, and a channel serves until then.

**No Claude setting changes it.** "Agents can only be added at the start of direct messages." is Slack's own notice. It appears when someone mentions `@Claude` in a DM they already have with another person, and Claude never receives the mention, because Slack adds agents to a DM only at creation. Don't escalate it to the Claude admin. Tell the user to accept Slack's offer of a private channel with the same people plus Claude and mention `@Claude` there, or to message Claude one-to-one.